Mean time to resolution fell by 40%, and 70% of cloud operations remediation work was expedited, according to Anthropic's case study of the cloud consultancy Caylent. Both numbers describe Claude running on Amazon Bedrock AgentCore. They were reported for the managed services offering that Caylent calls Accelerate for Agentic Cloud Operations.